Replaying a stored Claude Haiku 5.5 conversation requires attention to which account created it. The thinking blocks in that conversation work only in the account that produced them or in an account linked to it. This is a change from Claude Haiku 4.5, and it matters only to applications that store conversations and send them again through a different account. Such applications should replay each conversation through its producing account.